Where does the level go when Python code wants Claude to spend more or fewer tokens on a reply? It is a string, one of `"low"`, `"medium"`, `"high"`, `"xhigh"` or `"max"` in Anthropic's sweep example, though levels differ by model and any missing one must be dropped. In the Anthropic Python SDK that string is stored under the key `effort` in a dictionary, which `client.messages.create` receives through its `output_config` argument.

```python
response = client.messages.create(
    model="claude-opus-5-6",
    max_tokens=16000,
    messages=[{"role": "user", "content": prompt}],
    output_config={"effort": "low"},
)
```